**Does OpenTelemetry export send my agent's content to the collector?**

*I assumed that once I turn on telemetry in the Claude Agent SDK, everything the agent reads and writes lands in my observability backend. True?*

That assumption is wrong for the default setup. OpenTelemetry data from the Claude Agent SDK is structural by default: durations, model names, and tool names are recorded on every span, while the content your agent reads and writes is not recorded. Content is added through opt-in environment variables: `OTEL_LOG_USER_PROMPTS`, `OTEL_LOG_TOOL_DETAILS`, `OTEL_LOG_TOOL_CONTENT`, and `OTEL_LOG_RAW_API_BODIES`. Leave those variables unset unless your observability pipeline is approved to store the data your agent handles.